A product serving Simplified Chinese, Japanese, Korean and Indonesian speakers can check how near each language comes to English for its model. Claude Sonnet 5.6 posts 98.9%, 98.7%, 98.5% and 98.6% in that order. For Claude Opus 5.6 the values are 99.2%, 99.0%, 99.0% and 99.2%; for Claude Haiku 5.5, 97.7%, 97.4%, 97.0% and 97.1%; for Claude Fable 5.2, 99.6%, 99.5%, 99.6% and 99.4%. Because each is relative to the same model's English result, they don't rank models. All come from zero-shot Global-MMLU.